**A fallback credit token that works only once**

Most fallback credit tokens (beta) from Claude API refusals can be reused within their 5 minutes, but one kind allows a single use, and even a timeout or similar failure may consume it silently. Redeeming this kind takes the full conversation, along with the `system` and `tools` that were in effect, sent either with no thread or in a request that creates one. Continue requests are unable to redeem it. Such tokens come from requests refused in message threads.